**What per-tool connector permissions look like to Claude**

Per-tool connector permissions, set on a Claude Enterprise custom role by switching a connector to "Custom," determine which tools Claude can see. Only the granted tools are visible to it. If a role allows Jira's `search_issues` tool and blocks every other Jira tool, a member who asks Claude to create a ticket gets the reply "I don't have a tool for that." The request does not produce an error.